**Will Field monitor email us the brief? Also, how does it decide what's worth including?**

Its prompt asks for a Notion page, not an email. The last step in the instructions of this Claude Managed Agents quickstart is to write a dated digest page to Notion, under the team's field-watch database. The agent definition declares a Notion server at `https://mcp.notion.com/mcp` for that access.

On selection, the prompt says "Be ruthless about signal" and draws the line with two examples. A paper that restates a known result with a new benchmark counts as noise. A blog post that says "we shipped this in prod and here's what broke" counts as signal. A write-up of a real production failure is therefore the kind of item the prompt wants in the digest, while a familiar finding measured once more is not.